**`OTEL_LOG_TOOL_DETAILS=1` in Claude Code**

`OTEL_LOG_TOOL_DETAILS=1` adds tool parameters to Claude Code's OpenTelemetry tool events and span attributes: Bash commands, MCP server and tool names, skill names, user-authored workflow names and tool input. It is disabled by default. The variable doesn't control every appearance of MCP names. Some span attributes, such as `tool_name`, carry MCP server and tool names regardless of its value. In sessions that Claude Desktop owns, `tool_decision` and `tool_result` events still include `mcp_server_name` and `mcp_tool_name` for Desktop's in-process servers.

```bash
export OTEL_LOG_TOOL_DETAILS=1
```